At a marketing agency, a few enthusiastic staff want to tailor Claude to their own work and pass their setups to colleagues. The administrator who holds the Claude Enterprise Owner role isn't sure who should say how freely that happens.

The question falls under Governance, the rollout decision about customization. Claude Academy's Claude Enterprise deployment course points to the Owner plus those who own change management and enablement, an AI Center of Excellence being one example. The security lead joins as well if the posture isn't the Owner's alone to set.

What these people need from the administrator is the set of governance posture options and an account of what each option asks of members. If the agency has no obvious enablement owner, she can ask whoever runs the nearest function who should grow into the responsibility.